**Can the API write the compaction summary for a message thread, and can I trigger it whenever I like?**

It can write the summary, but you can't request one on demand. Message threads (beta) accept one form of the `compact_20260112` edit, known as compaction at a token threshold: the API writes the summary when the conversation reaches that threshold. A thread accepts the edit on the Claude API, Claude Platform on AWS, and Claude in Microsoft Foundry.

Compaction on demand isn't available with threads. If you want to pick the moment yourself, or you're on another platform that supports threads, write the summary in your code and send it as a normal message in a new create request with `system` and `tools`.